Henrik handles purchasing for a university physics group. Five months ago he prepaid a full year of Claude Team, and now the lab's principal investigator has been verified for the academic discount. Henrik's budget spreadsheet assumes one yearly invoice, so he wants to know whether the billing rhythm will stay the same.

It will change. When the Claude Team plan for scientists discount is applied to an annually billed Team plan partway through its annual term, the plan switches to monthly billing at the discounted rate: $0 per user per month for Standard seats and $15 per user per month for Premium seats. Henrik should plan for monthly invoices from then on. The months already paid for are not lost, because the unused portion of the prepaid term becomes a credit on the workspace's billing account that future monthly invoices draw down.